Whether an agent's work recurs on a timetable determines how the launch-your-agent skill finishes a Claude Managed Agents build. Work started on demand or by an event ends with a launch script or a webhook trigger. Work that comes around on a clock, like a market-hours poll, a nightly sync or a weekly digest, is the one case where the skill creates a scheduled deployment.